How many beta headers can unlock a refusal's credit token? The count is either four or two, depending on where Claude runs. Amazon Bedrock, its bedrock-runtime variant and Google managed Claude Models on Google Cloud get two: `fallback-credit-2026-07-01` and `fallback-credit-2026-06-01`. Microsoft Foundry, Claude Platform on AWS, the Anthropic managed Google Cloud offering and the Claude API get those plus `server-side-fallback-2026-07-01` and `server-side-fallback-2026-06-01`. The feature behind the token is fallback credit, a Messages API beta that bills a retry on a second model as if the conversation had been there from the start.